**All turns fail behind a company proxy**

A newsroom's fact-gathering agent runs on a self-hosted Claude Managed Agents server. The developer routed model calls through the company's gateway, which accepts the same requests as the Claude API with one long-lived credential. They kept the default `anthropic` provider and put the gateway's address in `ANTHROPIC_BASE_URL`. Since then every turn has failed, and the gateway's logs complain about a fallback field that it doesn't accept.

A gateway named in `ANTHROPIC_BASE_URL` might reject the field or the header that the server sends for server-side fallback. When that rejection is why every turn fails, set `inference.model_fallback` to `false` in the server's settings file:

```yaml
inference:
  model_fallback: false
```

Restart the servers after the edit, then run another turn. This setting addresses that particular cause, so confirm first that the gateway is objecting to the server-side fallback field or header.